**Q: I use `.with_raw_response` with the async Claude client in Python. Since upgrading to 1.0, `response.parse()` doesn't hand me the parsed result any more. Bug?**

It's an intended change. In Python SDK v1.0, released on August 20, 2026, results from `.with_raw_response` on the async client had to be parsed with an awaited call. Here `response` is the object that your `.with_raw_response` call returned:

```python
parsed = await response.parse()
```

Adding `await` in front of each such `parse()` call is the fix. The change was announced for the async client specifically, so look through your async code paths for every use of `.with_raw_response`. The SDK's v1 migration guide has before-and-after snippets for this and the other v1.0 changes.